A novelist on Claude Pro has left his laptop open for two days with a browser tab pinned, afraid that closing it will lose the answer to his support request. He can close it. In Claude support, chat and email are one conversation.

Every reply from Anthropic appears in the support messenger and is also emailed to the address on his Claude account. The account that counts is the one he was signed in with when he started the conversation, so if he has two accounts, that is the inbox to check. Replying to the email continues the same conversation, and he never has to return to the chat. The chat window can be closed at any time without missing a reply.